`d` and `--dry-run` are the two ways to see the detailed plan of `ant apply` (`ant` CLI 1.30.0 or later) before any Claude API resource changes. Typing `d`, short for details, works at the approval prompt in an interactive terminal:

```text
Apply these changes? (y)es / (n)o / (d)etails
```

The `--dry-run` flag prints that same detail and exits without changing anything. In both cases you get the fields of each resource to be created and a field-by-field diff of each update.